# A code review that wants one naming style everywhere

A print shop's TypeScript agent uses Claude to check paper stock on supplier sites. A reviewer spots underscores next to camelCase in the browser driver and asks the author to pick one style.

The mix is correct for the browser toolset in Anthropic's TypeScript SDK (beta). Wire-style names keep snake_case: `tab_id`, `state_changes` and the `left_click` member. SDK options and helper fields use camelCase: `urlPolicy`, `browserState`, `runToolsEagerly` and the screenshot result's `mediaType`. A single method of a `BetaAbstractBrowserToolset20260801` subclass can need both:

```typescript
protected override async screenshot(
  ctx: BetaToolsetCallContext,
  input: BetaBrowserScreenshotInput
): Promise<BetaScreenshotResult> {
  return { data: await this.backend.pngBase64(input.tab_id), mediaType: "image/png" };
}
```

The object returned by the `browserState` option works the same way, with `tab_id` in each tab entry and `state_changes` beside `tabs`. The `backend` object is the shop's own browser wrapper, so its method names are free to follow house style.